Coming back from lunch, Priya finds that Claude Code stopped a step while debugging her lab's analysis code. The notice says `[Unauthorized Access]`, and she has no idea what Claude actually tried to run.

The label comes from auto mode, in which a classifier reviews tool calls in place of routine permission prompts. It names a broad policy category from the server-side classifier, not the command. Priya has two places to see the call:

1. **The conversation.** She finds the blocked tool call there. If it is shortened or folded into a summary line, `Ctrl+O` opens the transcript viewer.
2. **The permissions dialog.** She runs `/permissions` in her terminal session, selects **Recently blocked**, highlights the row, and reads the command or input below the list.

On that tab she should go by the command or input, because Claude or the tool wrote the row's description.